**Advanced options**, on the Configure key step of the AWS KMS Create key wizard, holds two of the four settings required for Claude customer-managed encryption keys (CMEK): **Key material origin** must be KMS, and **Regionality** must be Single-Region key. The other two settings are **Key type** (Symmetric) and **Key usage** (Encrypt and decrypt). The key may be created in any AWS commercial region, and `us-east-2` gives the lowest latency.